A runner returned by `client.beta.messages.toolRunner({ ..., stream: true })` in the Claude TypeScript SDK (beta) is read with two nested `for await` loops. The outer loop yields one message stream per tool runner iteration. The inner loop yields the stream events of that iteration. Once the inner loop ends, `messageStream.finalMessage()` returns the completed message for the turn.

```typescript
for await (const messageStream of runner) {
  for await (const event of messageStream) {
    // handle stream events
  }
  const message = await messageStream.finalMessage();
}
```